**/ankra-profile**

The `/ankra-profile` slash command belongs to the Ankra plugin for Claude, which is listed in the Claude marketplace for operating Kubernetes with Ankra. It captures a cluster stack that is already working and turns it into a stack profile. That profile is reusable and parameterised, and it is meant for the fleet rather than only the cluster it came from.

```
/ankra-profile
```